To find out how long tasks take at each level of token spending on the Claude API, a developer runs an eval at every level and mixes the runs together in time. Completing one level and only then beginning the next is the order to avoid when seconds are being measured. The procedure is an effort sweep on the eval, with the effort levels interleaved.